**Self-test: keep-tail compaction across three AWS routes**

Background: keep-tail compaction is a Messages API beta (`compact-2026-09-04`) that summarizes a conversation's older messages and passes the recent turns along unchanged. AWS customers can reach it through Amazon Bedrock, Amazon Bedrock (bedrock-runtime) or Claude Platform on AWS, each with its own model list.

**1. Name the models covered on Amazon Bedrock, the listing distinct from `bedrock-runtime`.**
There are eleven: Claude Fable 5.1, Fable 5, Mythos 5.1, Mythos 5, Opus 5.5, Opus 5, Opus 4.8, Opus 4.7, Sonnet 5.5, Sonnet 5 and Haiku 5.5.

**2. How is the beta enabled on `bedrock-runtime`?**
Call the InvokeModel API and put `compact-2026-09-04` in the request body.

**3. What does `bedrock-runtime` cover?**
It covers sixteen models: Fable 5.2, 5.1 and 5; Mythos 5.2 and 5.1; Opus 5.6, 5.5, 5, 4.8, 4.7 and 4.6; Sonnet 5.6, 5.5, 5 and 4.6; and Haiku 5.5.

**4. How does Claude Platform on AWS compare?**
Its list is the `bedrock-runtime` list without Mythos 5.2 and Mythos 5.1. That leaves Fable 5.2, 5.1 and 5; Opus 5.6, 5.5, 5, 4.8, 4.7 and 4.6; Sonnet 5.6, 5.5, 5 and 4.6; and Haiku 5.5, with no Mythos model at all.

**5. An app needs Claude Mythos 5. Which AWS route lists it?**
Only Amazon Bedrock does.

**6. An app needs Claude Mythos 5.2. Which AWS route lists it?**
Only `bedrock-runtime` does, through InvokeModel.

**7. True or false: Claude Opus 4.6 is listed on all three routes.**
False. It is listed on `bedrock-runtime` and Claude Platform on AWS, but not on Amazon Bedrock.